**Starting a Go MCP server over stdio**

The last step in the `main` function of the Model Context Protocol (MCP) tutorial's Go weather server is to begin serving over the stdio transport, after the server has been created and its tools added. Logging in such a server belongs on stderr, for instance through `log.Println()`, since stdout output would corrupt the JSON-RPC messages. In the MCP Go SDK, this step is a call to `server.Run` with `context.Background()` and `&mcp.StdioTransport{}`.

```go
if err := server.Run(context.Background(), &mcp.StdioTransport{}); err != nil { log.Fatal(err) }
```